Feature flags, CI/CD, release orchestration and security are the four areas in which AI agents can be connected to CloudBees Unify, a DevSecOps platform. The Claude marketplace carries a connector for this purpose, described with the line "Connect AI agents to CloudBees Unify: feature flags, CI/CD, release orchestration, and security". That connector is named the CloudBees Unify MCP Server.